Work in progress isn't cut off when a Claude Managed Agents agent reaches its terminal lifecycle state. Sessions that were using the agent at that moment keep going. What stops is everything new: the agent is read-only from then on, and later sessions aren't able to reference it. The change can't be undone. That state is archived, and an agent enters it through `POST /v1/agents/{id}/archive`.